Each model has its own prompt cache on the Claude API. If turn one of a conversation goes to `claude-opus-5-6` and a fallback sends turn two to `claude-sonnet-5-6`, the second request differs from the first in its `model` parameter, whatever else stays the same. An A/B test or a router that switches models between turns has the same effect. A cached conversation should stay on one model throughout. With cache diagnostics enabled, the switch is reported as the `cache_miss_reason` type `model_changed`.